**Work-starting events at or over budget**

Work-starting events are those that would begin new work in a Claude Managed Agents (beta) session, and `user.message` is one example. While the session is at or over its budget, such an event is rejected with a 400 error. The error names the settle events that remain accepted: `user.tool_confirmation`, `user.tool_result`, `user.custom_tool_result` and `user.interrupt`. Changing or removing the budget resumes the work that the budget paused.